Before his research group adds any new software, a lab manager likes to know whether anyone has checked who is behind it. A postdoc has asked him about Enrichr MCP Server, a plugin in the Claude marketplace that provides gene set enrichment analysis using the Enrichr API, and he opens its listing to look.

The listing has a field called "Developer tier", and for Enrichr MCP Server the value is "Verified". The marketplace explains the label in one sentence: "Verified plugins come from developers whose identity Anthropic has verified." The developer named on the listing is Tianqi Tang. So the manager can tell his postdoc that Anthropic has verified the identity of the plugin's developer. The statement is about identity, and that is the scope in which he repeats it.